Scheduling for the Field monitor quickstart in Claude Managed Agents lives outside the agent definition, in a separate YAML file. That file uses relative paths for both the agent and the environment, and it lists no vault IDs:

```yaml
agent: "./agent.md"
environment_id: "./environment.yaml"
vault_ids: []
```

The key `environment_id` holds a file path here, even though its name ends in `_id`. The deployment is called `Weekly field digest` and is saved as `deployment-weekly-field-digest.yaml`.